Two services at a seed-catalog company lost Claude API access at the same moment, just after their identity providers switched to new signing keys. The plant-description writer recovered almost at once. The order-question bot stayed down.

Both use Claude Platform's Workload Identity Federation (WIF), which exchanges a provider-signed JWT for a short-lived Anthropic token. The difference lies in each registered issuer's `jwks.type`, the setting that tells Anthropic where to get the public keys (the JWKS).

The writer's issuer uses `discovery`. In that mode and in `explicit_url`, Anthropic caches the fetched JWKS, and tokens signed with a new key might fail with a signature error for up to 1 minute while the cache refreshes. The bot's issuer uses `inline`, which has no automatic refresh. Waiting does not help there: all exchanges fail signature verification until someone updates the issuer configuration with the new JWKS.